Organizations on a Team or Enterprise plan can give Claude work from inside Slack through a feature that has reached general availability. A public beta came before that release. Anthropic's changelog names the feature Claude Tag in Slack and lists Slack as its surface, with Team and Enterprise as the account types on which it is available.